**Worked example: finishing an identity provider switch on a Claude Team plan**

Priya is the Primary Owner of a Claude Team organization that already uses single sign-on (SSO) and is moving to a new identity provider (IdP). Her role qualifies, since Team and Enterprise plans require an Owner or Primary Owner, while Claude Console requires an Admin. The organization uses SCIM, the directory sync by which the IdP manages users. She has already stopped the old IdP's SCIM pushes, set provisioning to "Invite only," deleted the SCIM directory, and turned off Require SSO.

**Deleting the connection.** Priya clicks "Manage SSO," selects "Delete connection" under Danger zone, and types DELETE CONNECTION. The action is irreversible. Everyone whose email address is on the organization's verified domains is signed out, and they can get back in with an email link until Require SSO is turned back on.

**Checking the result.** She refreshes the "Identity and access" page. The button that read "Manage SSO" now reads "Setup SSO," which confirms the deletion.

**Connecting the new IdP.** She follows the SSO setup steps. JIT and SCIM are both available for provisioning, and she configures SCIM with group mappings enabled so that each user is assigned the correct groups in every connected organization. Under "Manage SCIM" she reviews which users have synced to the directory and confirms their groups. After testing the new connection, she turns Require SSO back on.

**Restoring provisioning.** The organization is still in "Invite only" mode. Priya selects "Sync with SCIM" and clicks "Save Changes." A team using JIT would pick "Approve automatically (JIT)" at this point and save in the same way.